**Reading timestamps and the `"session"` value in a file metadata response**

A timestamp written as `2025-04-15T18:37:24.100435Z` shows the form that two fields take when the Claude API describes a file: `created_at` and `expires_at`. The value `"session"` turns up one level deeper, as the `type` of an object that also has an `id`, and that object is named `scope`. These shapes come from the example response of Get File Metadata, the beta endpoint called with `GET /v1/files/{file_id}`.